**Managed Agents on Bedrock: do sessions share a container? And what kicks one off nightly?**

Two separate AWS services answer these questions for Claude Managed Agents on Amazon Bedrock, which is in beta.

When the agent's built-in tools run in your AWS account, Amazon Bedrock AgentCore Runtime is the service that runs them. It gives every session a container of its own, so two sessions on AgentCore Runtime don't share one.

For the nightly job, use Amazon EventBridge Scheduler. It can start Claude Managed Agents sessions on a schedule, which covers a recurring run like the one you describe.